**I learned that you have to be in the original project folder to resume a Claude Agent SDK session by ID. Is that still true?**

That describes the behavior before Claude Code v2.1.223, when the lookup covered only the current project directory and its git worktrees. From v2.1.223 on, Claude Code searches beyond the current project directory for the ID, so a session ID passed to the `resume` option works from any working directory.

Two limits remain. An Agent SDK version that bundles an older Claude Code CLI still uses the narrower lookup, so the old rule may apply to your installation. The session file also has to exist on the machine where you resume, because the wider search covers other directories and not other hosts.